OpenSEO, a search engine optimization (SEO) plugin in the Claude marketplace, says it connects with integrations such as Google Analytics, and its listing shows nine tools for that service:

- `get_google_analytics_audience_breakdown`
- `get_google_analytics_ecommerce_performance`
- `get_google_analytics_key_events`
- `get_google_analytics_measurement_health`
- `get_google_analytics_organic_landing_pages`
- `get_google_analytics_organic_overview`
- `get_google_analytics_page_performance`
- `get_google_analytics_site_search`
- `get_google_analytics_traffic_acquisition`

Every one of the nine names begins with the same prefix, `get_google_analytics_`.